Anthropic's Education team is the group that academic institutions can contact to learn how Anthropic partners with them. It is reached through the education-plan contact page on claude.com, at https://claude.com/contact-sales/education-plan. That page is headed "Contact Anthropic's Education team" and invites visitors to "Connect with us to learn more about how Anthropic partners with academic institutions."